A woman who runs a one-stall food business watches large restaurant chains get expert advice on how to grow, and she wonders whether a seller her size can get anything similar. If she is a merchant partner on Grab, she can turn to its Merchant AI Assistant. Anthropic's Claude Platform customer case study describes Grab as Southeast Asia's leading super-app and says the company uses Claude to power this Assistant. The tool is meant for Grab's millions of merchant partners, a group that includes established businesses as well as everyday entrepreneurs like her. Its purpose, as the case study puts it, is to democratize business consulting: to give these merchants the kind of expert guidance that was traditionally available only to large enterprises.